On a host with little free memory, the process of a Claude Code background session can exit before it has finished starting. Agent view, the research-preview list that `claude agents` opens, once gave only the bare exit reason for such a row. Claude Code v2.1.199 added a hint about the likely cause and what to do, and the row status read `possibly low memory — free some up and retry`.